**My nightly sync may send the same tag value twice. Do I need to check for duplicates first?**

*It copies cost codes from our finance system into a Claude Enterprise project tag key, and I'd like to avoid writing dedupe logic.*

You can skip the duplicate check. Adding a value to a tag key's list of allowed values through the Admin API (beta) is safe to repeat, and a value that's already listed comes back unchanged. Do look at `archived_at` in the response, because a timestamp there means the value is archived. In the Python SDK:

```python
import anthropic

client = anthropic.Anthropic()

tag_value = client.beta.organization.apps.project_tag_keys.values.create(
    "tkey_011CApj74oBi3YEPAowfXi4W",
    value="CC-4410",
)

if tag_value.archived_at is not None:
    print(f"{tag_value.value} is archived")
```

An `archived_at` of `null` (`None` in Python) means the value isn't archived.